An IT administrator at a corporate legal department keeps an inventory of every integration her lawyers use, with each tool recorded by its exact name. She has reached the entry for Harvey in Claude and needs the full list.

Harvey's listing in the Claude marketplace names five tools provided by the Harvey MCP server:

- Ask Harvey
- Ask Harvey About Vault Project
- Ask Harvey With Knowledge Source
- List Vault Projects
- List Knowledge Sources

The first three line up with what the server supports: general legal inquiries, analysis over Vault projects, and research questions for select knowledge sources. The last two are discovery tools, which list the available Vault projects and knowledge sources. Her inventory entry therefore shows three tools for asking and two for listing.